**Q: Apart from going straight to Anthropic, where else can I get the Claude Messages API? Just give me the full list.**

Six platforms offer it besides the Claude API, and they fall into three groups:

- **AWS:** Amazon Bedrock, Amazon Bedrock (bedrock-runtime), and Claude Platform on AWS
- **Google Cloud:** Claude Models on Google Cloud (Anthropic managed) and Claude Models on Google Cloud (Google managed)
- **Microsoft:** Microsoft Foundry

Counting the Claude API itself, that makes seven platforms. The Messages API, which is the interface for prompting Claude models directly and suits custom agent loops and fine-grained control, has the status "Available" for all models on each of them.